**Giving Claude instructions that depend on the model**

An organization may have an instruction that should apply only when Claude Code is running certain models, and adding it to every CLAUDE.md would be tedious. A hook that fires once the session's model has changed can supply the guidance instead. Such a hook cannot stop anything, as the change is complete before it runs. The event to register for is PostModelSwitch, which is available in Claude Code v2.1.251 and newer.